A tech lead at a car-wash subscription service is coaching a junior developer, who keeps asking when Claude should get strict orders and when it should get room to decide. The lead wants a picture that is easy to remember.

For Agent Skills on Claude Platform, one analogy covers it: think of Claude as a robot exploring a path. Sometimes the path is a narrow bridge with cliffs on both sides, and only one way forward is safe. A database migration that must run in exact sequence is such a bridge, so the Skill's `SKILL.md` should give specific guardrails and exact instructions. This is low freedom. Other times the path crosses an open field with no hazards, where many routes succeed. Code review, where context determines the best approach, is a field. There the Skill gives general direction and trusts Claude to find the best route, which is high freedom.